Omar is making a weather lookup available to AI assistants for a farming cooperative. He knows what his function does, but not how to describe it so that clients see its label, its purpose and the input it needs.

Model Context Protocol (MCP) version 2026-07-28 describes each tool, an operation a language model can invoke, as an entry in the `tools/list` response. The specification's example entry gives Omar a shape to follow:

```json
{
  "name": "get_weather",
  "title": "Weather Information Provider",
  "description": "Get current weather information for a location",
  "inputSchema": {
    "type": "object",
    "properties": {
      "location": {
        "type": "string",
        "description": "City name or zip code"
      }
    },
    "required": ["location"]
  },
  "icons": [
    {
      "src": "https://example.com/weather-icon.png",
      "mimeType": "image/png",
      "sizes": ["48x48"]
    }
  ]
}
```

Here `name` uniquely identifies the tool, `title` and `description` are human-readable, `inputSchema` requires a `location` string, and each icon has `src`, `mimeType` and `sizes`.